**Anthropic PHP SDK 1.0.0**

Version 1.0.0 of the Anthropic PHP SDK (`anthropics/anthropic-sdk-php`) was released on 2026-10-21. Its main change was support for the new API version 2026-10-21, which was marked as a breaking change. The release also extended the call that lists spend limits with two additions: a `workspace_id` filter and a new scope type named `usage_tier`. The previous release was 0.61.0, dated 2026-10-20.